**Connector missing from the Claude Console or lacking a test button**

The **Connectors** area on an OAuth app's **Settings** tab in the Claude Console is where you open the test page for sign-up from your connector (beta). A connector can be absent there, or have no test button, for these reasons:

* Your Claude account doesn't have both Console Admin and a role that manages the listing.
* The listing isn't published, isn't **Verified**, or has more than one server address.
* The listing's **Authentication requirement** isn't **Always required**, or the connector displays a form in Claude before it connects.